Three layers work together against an agent sending data out through the web on Claude Managed Agents (beta). Limited networking on the environment is needed because `bash` is unaffected by web tool domain lists. An `allowed_domains` list is needed because fetched pages, search results, custom tool results and end-user text can all supply new links. The third layer is built in: `web_fetch` opens only URLs previously seen in the session, making it less likely that injected text constructs one holding private data. A comparable check, with different accepted sources, exists in the Messages API.